**When I interrupt a Managed Agents turn, my half-written preview hangs there forever with a typing cursor. What should end it?**

Use `span.model_request_end` as the cleanup signal. Your code is probably waiting for the buffered `agent.message`, the complete message that normally replaces a preview. In Claude Managed Agents (beta), that event might never arrive if the turn errors or is interrupted. `span.model_request_end`, which marks the end of the model request, still does.

When you receive it, close any preview that its buffered event hasn't reconciled. No more `event_delta` text fragments are coming for that preview, so there is nothing left to wait for.